**`allowed_domains` and `blocked_domains` for self-hosted agents**

`allowed_domains` and `blocked_domains` are per-tool settings in the agent toolset that restrict the `web_search` and `web_fetch` tools in Claude Managed Agents (beta). They matter in a `self_hosted` environment because those two tools execute on Anthropic's servers, exactly as they do in a `cloud` environment. The sandbox's other network egress is whatever your VPC or firewall allows, but those rules never see the traffic of the web tools. If the agent needs no web access through them, turn the tools off instead of listing domains.